`ReadMcpResourceTool` is the name to deny in Claude Code's permission rules when MCP resource reads need to be blocked.

```text
ReadMcpResourceTool
```

The rule is needed because `deny` rules for a server's skills or tools, such as `Skill(mcp__docs__*)` or `mcp__docs`, still allow normal resource reads from that server. Denying `ReadMcpResourceTool` has a wide effect: it blocks resource reads on every server, and it also blocks the supporting files of MCP skills that you allow.